Two agent jobs share one session in a C# app that plans trade-show booths, and the highlighted step in one job's timeline sometimes jumps because of progress in the other.

Claude Managed Agents (beta) gives enough identifiers to separate them. With dynamic workflows turned on for the agent, the session's stream carries `workflow_run.phase_started` when a workflow run enters one of its phases and `workflow_run.phase_ended` when it leaves a phase. Both events name the run in `workflow_run_id` (C#: `WorkflowRunID`) and the phase in `workflow_run_phase_id`, so the app picks the timeline by run and the step by phase.

C# and Go spell the phase field `WorkflowRunPhaseID`, Java `workflowRunPhaseId` and PHP `workflowRunPhaseID`. The ended event includes one more field, `phase_started_id`: `PhaseStartedID` in C# and Go, `phaseStartedId` in Java, `phaseStartedID` in PHP.